**Manual extended thinking: which `tool_choice` to pair it with**

Manual extended thinking is the Claude API mode selected by `thinking: {"type": "enabled"}`. While it is active, no Claude model can be forced to call a tool, so the `tool_choice` types `any` and `tool` are off the table. When you want a tool used, send `auto` and explain in the prompt when the tool applies:

```json
{
  "thinking": { "type": "enabled", "budget_tokens": 10000 },
  "tool_choice": { "type": "auto" }
}
```

The only other type supported in this mode is `none`, which prevents tool calls.